Trussi AI is a Claude marketplace plugin that, among other things, brings schedules and activity from the Trussi roofing CRM (customer relationship management system) into Claude. Its listing says it can show calendar, labor and delivery schedules for any day or date range. It can also read activity timelines for a project or for an individual user, and it can run the reports that a user has saved.